**Code review: a Python service that relies on default thinking retention**

The change under review routes one Claude API conversation either to Claude Sonnet 4.6 or to Claude Haiku 4.5 and enables context editing (beta) with these arguments:

```python
betas=["context-management-2025-06-27"],
context_management={"edits": [{"type": "clear_tool_uses_20250919"}]},
```

**Comment 1: thinking is not configured.** This edit list covers tool results only. The two server-side strategies, `clear_tool_uses_20250919` for tool results and `clear_thinking_20251015` for `thinking` blocks from earlier assistant turns, are configured independently. Listing the first leaves thinking on the per-model default.

**Comment 2: the two routes have different defaults.** Without `clear_thinking_20251015`, Claude Sonnet 4.6 and later keep all prior thinking. So do Claude Opus 4.5 and later, Claude Haiku 5.5 and later, and every Fable and Mythos model. Claude Haiku 4.5 belongs to the other group: Claude Haiku 4.5 and earlier, Claude Sonnet 4.5 and earlier, and Claude Opus 4.1 and earlier keep thinking only for the turn in progress. The same history is thus treated one way on the Sonnet 4.6 route and another way on the Haiku 4.5 route.

**Requested change.** Add the `clear_thinking_20251015` strategy, which overrides the default, and set its `keep` parameter explicitly. Any code that spans multiple model classes should do this instead of depending on each model's default. Pick the `keep` value according to the service's priority, either reasoning continuity or free context space.